**`session.rtms_started` and `session.rtms_stopped`**

`session.rtms_started` and `session.rtms_stopped` are the Zoom RTMS webhook events for Video SDK sessions: one arrives when the RTMS stream is ready for a session, the other when it ends. To receive them, a developer opens the Video SDK app settings in Zoom Marketplace and adds an Event Subscription covering both. The two-step setup appears in the RTMS webhooks reference of the partner-built Zoom plugin, part of the anthropics/knowledge-work-plugins repository.